**Do I still have to copy numbers over from my data provider by hand?**

Right now I keep a data platform open in one window and paste figures into the chat in another. I assumed that's the only way to get financial data into Claude.

**Answer:** It isn't the only way. Claude for Financial Services links directly to financial data providers through integrations called Connectors, with Daloopa and Morningstar as the providers you can access. With a Connector in place, financial data comes straight into the analysis you are doing with Claude, so you don't need to switch between platforms to fetch it. Daloopa supplies public company financial data, while Morningstar supplies investment research and ratings.